On Monday night a freelance web developer wanted snappier replies from Claude Opus 5.5 to chase a live bug. On Tuesday she opens a new Claude Code session and sees the small `↯` icon still showing, though she changed nothing that morning.

This is the default. Fast mode, the high-speed configuration she enabled with `/fast`, persists across sessions on the Anthropic API when it's turned on in an interactive session and the model supports it. Because it costs more per token, she can run `/fast` again to toggle it off when cost matters more than latency.

Fable 5.2 has an extra condition: fast mode persists on it only if she turned fast mode on while using Fable 5.2. Having enabled it on Opus 5.5 doesn't count, so she would select Fable 5.2 and run `/fast` there. Setting `fastModePerSessionOptIn` to `true` makes every session start with it off.